# Three Timelines: How Claude Code Talks to stdio, SSE and HTTP MCP Servers

Each type of Model Context Protocol (MCP) server goes through its own sequence of events in a Claude Code plugin. The plugin-dev plugin's mcp-integration reference lays them out as follows.

## stdio: a local process
1. Claude Code spawns the process using the configured `command` and `args`.
2. Messages in JSON-RPC format pass over stdin and stdout.
3. The process keeps running for the entire Claude Code session.
4. When Claude Code exits, the process is terminated.

## SSE (Server-Sent Events): a hosted, streaming connection
1. An HTTP connection is established to the server's URL.
2. A handshake negotiates the MCP protocol.
3. The server streams events via SSE.
4. The client sends an HTTP POST for each tool call.
5. After a disconnect, reconnection is automatic.

An SSE server that uses OAuth adds a sequence that Claude Code handles itself, so the configuration needs only `type` and `url`. On first use the user is prompted to authenticate, and a browser opens for the OAuth flow. Tokens are then stored securely and refreshed automatically.

## HTTP (REST API): independent requests
1. A GET request discovers the available tools.
2. A POST carrying the tool name and parameters invokes a tool.
3. A JSON response returns results or errors.

The three differ in what persists. A stdio server lasts as long as the session, an SSE connection is restored after it drops, and the HTTP type is stateless, with every request independent of the others.